**Seeding a memory store from a local file**

*I have a style guide on disk and want it saved as a memory for my Managed Agents. Will `--content @./style-guide.md` do it?*

It won't. The `--content` flag on `ant beta:memory-stores:memories` is a plain scalar flag that sends an `@path` value as written, so the memory would hold the path string rather than your guide. The `ant` CLI does expand the reference in a stdin body, so set the field there and quote the value:

```yaml
content: "@./style-guide.md"
```

Supply that body as a heredoc, a here-string or `< file`. Leave `--content` off the command, because a flag wins over the same top-level scalar field in the body.